**Telling whether a newly set MCP server connected**

A failed connection leaves three traces after a TypeScript Agent SDK `setMcpServers()` call: failure text under `errors`, a `failed` row in `mcpServerStatus()`, and the server's name in the list of servers that were added or replaced. Being on that list therefore says nothing about a working connection. Claude Code versions earlier than v2.1.257 differed in one case, as they put a server whose connection attempt threw under `errors` alone. The list is the `added` array of `McpSetServersResult`.